**How far the Claude tab review reaches in Manual mode**

On an LLM gateway, the safety review that Claude Desktop 19.28495.1 or later requests from the model provider in **Manual** mode reaches beyond the sessions an administrator might think of first. It applies to sessions in the Claude tab, and two kinds are easy to overlook when tracing review requests at the gateway. One is each run of a scheduled task. The other is a chat where advanced file analysis is on.